In the IAM user list of a pottery studio's class-booking app, the owner-developer notices an entry that he never created by hand. It appeared the day a teammate generated a long-lived key in the Amazon Bedrock console to try Claude. That key works, although he had earlier attached a Deny policy against such keys to an IAM user.

The key is a long-term bearer token, which can call Claude in Amazon Bedrock without signed requests. For every long-term token that it generates, the Amazon Bedrock console creates a new IAM user, and the token carries that user's permissions. A Deny policy on an individual IAM user blocks only that user's tokens, so tokens generated in the console afterward escape it.

If the account is a member account in AWS Organizations, he can attach the policy as a service control policy (SCP). It then covers every IAM user in the account, new ones included.